A beta tester of Jonas's desktop chat application complains that a connected recipe server triggered a model call in the background, and she only noticed afterwards. Jonas, who wrote the application's Model Context Protocol (MCP) client code, had simply forwarded the server's request straight to the model.

The request in question is MCP's `sampling/createMessage`, in which a server asks the client to sample an LLM. The 2026-07-28 specification expects a human in the loop here: the client should inform the user before sampling begins, so that the user can inspect the request and decide whether to approve it.

Jonas's fix is to pause when a `sampling/createMessage` request arrives, show it to the user, and start sampling only if she approves. Sampling is deprecated as of protocol version 2026-07-28 (SEP-2577) but stays in the specification for at least twelve months.